**Before I sign off on Voyage AI for embeddings next to Claude: are there official clients, or only a REST endpoint? And do the clients come with strings attached if our key is from MongoDB Atlas?**

Both exist. Anthropic has no embedding model of its own, and Voyage AI by MongoDB, a third-party provider, gives you three ways in:

- The official Python package, `voyageai`.
- An official TypeScript client.
- Plain HTTP requests to the Atlas Embedding and Reranking API.

Each client has one condition when you authenticate with a model API key created in Atlas. The Python package has to be at version 0.3.7 or later. The TypeScript client needs its `environment` option set to `https://ai.mongodb.com/v1`. MongoDB's documentation describes the TypeScript setup in more detail.